Wedia Group is a small software company based in Europe that provides digital asset management (DAM) solutions, which its customers use to organize, search and make use of their visual content. Anthropic's case study of the company, filed under the Claude Platform product, describes Wedia as a leading DAM provider. Wedia powers its platform with Claude in Amazon Bedrock, and it uses the model to improve metadata generation, multilingual support and the overall user experience for its clients.